**Where does a late tool result go on a message thread? Claude Messages API, async tools.**

It goes at the very front. With async tools, a running result reports that a call is still in progress, and a late result follows for that call afterward. On a message thread, you send either kind on a continue request (any request after the create request that started the thread), like any other new message.

A late result has an extra placement rule: put it in the request's first message, and within that message put it before any text. If it appears elsewhere in `messages`, it can cause a 404 error or the `unexpected tool_use_id` error. When either error follows a late result, check its position.